To hear when a task has finished, a Claude Code user can ask Claude to play a sound on completion, and Claude can build the hook-based notification itself. Anthropic listed this tip in April 2026 next to another one: keep required user interactions few by grouping questions together and providing enough context for the work to continue. Its stated reason is that each user turn adds reasoning overhead. Both suggestions come from Anthropic's best practices for Claude Opus 4.7.